# Worked example: token lifetime for a GitLab pipeline on the Claude API

An administrator wants GitLab jobs to obtain Anthropic OAuth access tokens through a federation rule, the object that binds an external OIDC identity to Anthropic.

**Authentication.** She runs `ant auth login --scope org:admin`, because the beta endpoint `POST /v1/organizations/federation_rules` requires an OAuth access token with that scope. A token from a workload identity federation rule would also serve, but her Admin API key would not be accepted. The rule she creates is owned by her organization.

**Scope.** Since she uses an OAuth token, she can manage rules whose `oauth_scope` is `workspace:developer` or `workspace:inference`, and she picks the second. A different scope might have required a Console session.

**Tenant constraint.** GitLab is on the list of well-known shared issuers, along with GitHub Actions, Buildkite, Terraform Cloud and Google. Her rule therefore has to restrict tenant identity. The choices are an identity-bearing claim, a subject prefix that pins the tenant, or a CEL condition that references an identity claim.

**Lifetime.** She sets `token_lifetime_seconds` to 7200, inside the allowed range of 60 to 86400. Leaving it out would have given 3600. The cap on a minted token is `max(60, min(token_lifetime_seconds, 2 × remaining assertion validity))`, where the assertion is the external token presented for exchange.

| Assertion validity left | Doubled | Cap on the minted token |
|---|---|---|
| 5400 s | 10800 s | 7200 s |
| 600 s | 1200 s | 1200 s |
| 20 s | 40 s | 60 s |

Her configured 7200 seconds is the cap only when the assertion has at least 3600 seconds left. Below that, the doubled validity governs, down to a floor of 60 seconds.